The `tres-tx-story` skill in the TRES Finance plugin for Claude Code labels each arrow in its transaction diagram with a token amount and symbol, and it formats the amount according to size:

- 1,000,000 or more: `"1.2M"` style, one decimal
- 1,000 or more: `"264K"` or a comma-separated integer such as `"12,233"`
- 1 or more: rounded to at most 2 decimal places
- under 1: up to 4 significant figures, as in `"0.033"`